Approve Connector Request is a beta Organization endpoint of the Claude API that acts on the organization's Connector Request for one directory connector, named in the path by `directory_connector_id`. The call has two effects. It enables the connector for the organization, and it approves every member who is waiting on that connector.

```
POST /v1/organizations/connector_requests/{directory_connector_id}/approve
```